**Update Slack Channel, Update Slack Workspace and Set Up Slack Channel**

Update Slack Channel and Update Slack Workspace both require a `settings` object, named `Settings` in the C# and Go SDKs. Set Up Slack Channel accepts the object but doesn't require it. These operations belong to the Claude Tag API, which is in beta and available to Claude Enterprise organizations only. Inside the object, each of the six settings is optional, as in this update that touches one of them:

```json
{"settings": {"enabled": true}}
```